**Q: Bedrock words its too-long error differently from Anthropic. Doesn't that break Claude Code's auto-compaction behind the Claude apps gateway?**

Not on gateway v2.1.233 or later. Amazon Bedrock rejects an oversized prompt with `Input is too long for requested model.`, an error in Bedrock's own shape. The gateway replaces that text with a token:

```
capability_rejected: prompt_too_long
```

Claude Code compacts automatically when it sees that token, just as it does on the message `prompt is too long`. The replacement is one case of a general rule: a `400` or `413` in a provider's own shape reaches the developer as a `capability_rejected:` token when the gateway can classify it.